**Tracing agent-to-agent messages in Managed Agents on Amazon Bedrock**

A message from one agent to another is recorded on both sides. On the sending side, the sender's output stream gets an event meant for observability, typed `agent.thread_message_sent`. On the receiving side, arrival of the message puts a delivery event into the input stream of the target thread, typed `agent.thread_message_received`. The beta List Events endpoint for Bedrock sessions returns them as `BetaManagedAgentsAgentThreadMessageSentEvent` and `BetaManagedAgentsAgentThreadMessageReceivedEvent`.